Columns of numbers mean little to Imani, a postal carrier who would rather see how her walking and heart rate change than read about it. The health features in the Claude iOS app display insights from Apple Health as native iOS charts directly inside the conversation. They are in beta, for US users on Pro, Max and Ultra plans, and need her permission to read the data.

Three kinds of visuals can appear. Bar charts compare activity across days or weeks, which suits "What patterns do you see in my step count throughout the week?" Line charts track trends over time, such as pace, heart rate or weight. Progress indicators cover goals and milestones. Tapping a chart element shows more detail about that data point. Claude is not a medical device and cannot provide medical guidance; Imani should always consult a licensed professional.